**Q: Customers send us all sorts of things: drawings, a paragraph of specs, STEP files, "same as last time but longer." How does rfq-to-quote in Claude for Manufacturing get a model out of each?**

Step 7 of `rfq-to-quote`, the design step, has four paths.

Path C2 starts from a drawing and path A from text specs. Both build an estimating model in a new document using the create-from-scratch calls, such as sketch, extrude and cut.

Path B suits the repeat part. It adapts a prior part's model by opening it, applying parameters and saving as new, the same mechanism `design-space-explore` uses, described in `adapt-prior-model.md`.

Path C1 imports a customer's STEP file. The plugin's CAD adapter reference marks that path as unverified.